**Seeing the settings that actually apply in a Claude Tag channel**

What a Slack channel stores and what takes effect in it can differ, because Claude Tag channels inherit from settings levels above them. To get the effective values from the Claude API, with each member of `sources` naming the level of origin, add `include_inherited=true` to the beta request `GET /v1/organizations/claude_tag/slack_channels/{id}` (Get Slack Channel). Callers of this form should expect an HTTP 503 when a settings level is unreadable, since the endpoint fails the request in that case instead of resolving against the level.